**Where do I look up the exact HTTP method and path for a Zoom REST API call?**

Zoom's official documentation is the API Hub at https://developers.zoom.us/api-hub/. It publishes OpenAPI endpoint inventories by domain at this URL pattern:

```
https://developers.zoom.us/api-hub/<domain>/methods/endpoints.json
```

If you work with the Zoom plugin from Anthropic's knowledge-work-plugins repository, there is also a local option. Its `build-zoom-rest-api-app` skill says that most domain files under its `references/` folder are aligned to those official `endpoints.json` inventories, and it tells you to treat these files as the local source of truth for method and path discovery. The claim of alignment covers most of the domain files, not all of them.